# Briefing for buyers: what the supplier escape chain hands to purchasing

**Subject:** the `supplier-escape-to-alternate-source` skill in Anthropic's Claude for Manufacturing plugin.

**Why purchasing is involved.** The skill observes that quality and purchasing live in different systems and different departments. As a result, it says, a quality finding essentially never starts a sourcing action automatically today. Closing that handoff is the chain's whole point, which is why the skill labels itself the plugin's "cross-area proof point."

**What reaches the sourcing step.** Quality's conclusion arrives as a supplier-caused flag, the record stating that a vendor caused the defect. The flag carries an `approval_state`. The sourcing skill, `supplier-quote-request`, is directed to check for approval and not infer it from the flag being present. An unapproved flag goes no further than a report that the finding needs an owner.

**What systems are needed.** No connector is mandatory. Microsoft 365 and the ERP, either Oracle NetSuite or Infor M3, are read when connected. Otherwise pasted findings, uploaded drawings and file exports are enough. The starting nonconformance can be inspector notes, an inspection export or a customer complaint, and the drawing and specification come as PDF.

**What happens after release.** The chain stops once a person releases the request for quotation (RFQ) package, but `supplier-quote-request` keeps the sourcing event moving. It drafts one email per supplier, which the buyer sends. It tracks responses and chases, reads returned bids into one shape, compares them and offers a recommendation. The buyer makes the choice, and the skill notes who decided and when. This stage is not a third gate of the chain.